Helm and Docker Compose take different routes to serving a new server certificate when a Claude Enterprise MCP tunnel switches to a certificate authority (CA) that setup added. After `openssl verify` passes, Helm runs `kubectl -n mcp-tunnel rollout restart deployment/mcp-tunnel`. Docker Compose looks in the `mcp-proxy` log for `TLS certificate reloaded` with a time after setup ran. The proxy and tunnel client containers are created again only when 2 minutes go by without that line.